`idle` with stop reason `requires_action` is the state that a Claude Managed Agents (beta) session stays in when its self-hosted worker cannot mount a memory store at claim time, the moment the worker takes the work from the queue. The worker (the SDK `EnvironmentWorker` in Python, TypeScript or Go) fails the work item, and the session emits no error event. When this state appears shortly after a claim with no error event, look in the worker's log for a mount error.